Audio is not among the things kept when Claude sits in on a video call. Three records are saved instead: a transcript, a summary and screen descriptions. People can tell Claude has joined because it shows up as one of the participants and puts a notice in the chat. Anthropic describes Claude Meetings, its beta for video calls, as working this way.